**Trying a different model for one session in Claude Code**

Priya, a backend developer, picked another model in Claude Code for a single refactoring job. The next morning her new session opened on that same model, which she had not intended.

This traces to Claude Code 2.1.153 (May 28, 2026), which changed `/model` to save the selected model as the default for new sessions, matching the IDE. To switch for the current session only, that release used the `s` key in the model picker. It replaced the `d` action, which since 2.1.144 (May 19, 2026) had set the default while an ordinary selection lasted one session.

Priya had also customized that picker action. Anyone who had customized the `modelPicker:setAsDefault` keybinding needed to rename it to `modelPicker:thisSessionOnly` in keybindings.json.